**Reading Anthropic's address lists from your side of the firewall**

A network engineer might expect "inbound" to mean traffic arriving at their own servers, but Anthropic's naming runs the other way. Connections that reach your systems from Anthropic, such as calls to your MCP server, come from what Anthropic calls its outbound IP addresses. Connections your network opens toward Anthropic go to its inbound IP addresses. Anthropic keeps both lists fixed and gives notice before changing them, though certain traffic travels over addresses that appear on neither list.